Tomasz writes Go for a surveying firm whose map-processing agent executes its commands on the firm's servers. He has sketched a homemade daemon that would pick up each new job and run whatever the agent asks for, and he is unsure how the agent's saved notes would reach those servers.

Claude Managed Agents already supplies the first piece. Prebuilt self-hosted workers claim sessions from a self-hosted environment and run their tool calls. They ship in the `ant` CLI and in three SDKs: Python, TypeScript and Go, so Tomasz can use the Go SDK or the CLI.

The notes belong in a memory store, a collection of text documents that an agent reads and writes across sessions. In a self-hosted sandbox, meaning one on your own infrastructure, your worker downloads the memory store into the sandbox and syncs it back to the store.